For searching a contract repository and retrieving documents, Claude can draw on seven tools. Two have search in their names, `search_documents` and `global_search`. Three fetch or download: `get_document`, `get_signed_documents` and `download_file`. The remaining two are listing tools, `list_document_types` and `list_org_fields`. They are part of the Chamelio connector that Chamelio publishes on the Claude marketplace.